`model` is the one field of `agent_with_overrides` that can never be cleared. That object changes an agent's configuration for a single Claude Managed Agents session, and `null` normally clears a field there. For `model`, the request fails with a 400 error, `agent_model_required`. This Python call triggers it:

```python
client.beta.sessions.create(
    agent={"type": "agent_with_overrides", "id": agent.id, "model": None},
    environment_id=environment_id,
)
```

Omitting `model` inherits the agent's model, and supplying a value replaces it.